A technical writer updating internal notes finds a reference to a Model Context Protocol (MCP) group on "primitive grouping" and cannot locate it under that name anymore. He wonders whether it was disbanded.

It was renamed. On 2026-09-21, the MCP Primitive Grouping Interest Group became the Progressive Disclosure group, and on the same date it was converted from an Interest Group to a Working Group. Its initial charter was dated 2026-06-18. The MCP Progressive Disclosure Working Group explores how primitives (tools, resources, prompts and tasks) might be organized beyond the protocol's flat lists. The writer should update his notes to the new name and group type, and treat mentions of Primitive Grouping from before 2026-09-21 as references to the same group.